**Q: How do I make a Claude Code slash command that reviews whatever files I've changed?**

Use the "Review Pattern" from the command-development skill in the plugin-dev plugin. It allows the Read tool and git commands, then runs `git diff --name-only` inline. The `!` followed by a backticked command executes bash to gather context before Claude processes the prompt, so the list of changed files is injected.

```markdown
---
description: Review code changes
allowed-tools: Read, Bash(git:*)
---

Files changed: !`git diff --name-only`

Review each file for:

1. Code quality and style
2. Potential bugs or issues
3. Test coverage
4. Documentation needs

Provide specific feedback for each file.
```

Claude is told to check every file against those four criteria and to give specific feedback per file.